**Anthropic services in the default allowed domains of Claude Code cloud environments**

The Anthropic services group of the default allowlist for Claude Code cloud environments has nine domains: api.anthropic.com, docs.claude.com, platform.claude.com, code.claude.com, claude.ai, claude.com, support.claude.com, anthropic.com and www.anthropic.com. Cloud sessions can reach them under **Limited** network access with the **Allow package managers** checkbox checked, as in a new environment. Organizations with the unified HIPAA configuration applied should consult that configuration's network access rules.